Two complaints came back on Daniel's last outage report. The account team said "some customers were affected" gave them nothing to use when discussing service-level agreement (SLA) credits. His director said it read as if no real customer had been involved.

Both gaps close through the prompt he gives Claude Cowork for the incident review. First, he asks Claude to "quantify how many customers were impacted and for how long." Asking how many and for how long forces a number that he can bring to the SLA-credit conversation. Second, he lists "direct customer quotes" among the things Claude should pull. The voice of affected customers is the part that leadership pays attention to, so Daniel requests those quotes explicitly instead of hoping they appear.